**Q: Does asset-comps research my own asset too, or only its rivals?**

It researches both. The Research phase of the asset-comps skill, in Anthropic's anthropics/life-sciences repository, tells Claude to cover the subject asset (the one that competitors are compared against) at Level 1 depth, the most exhaustive tier, because it has its own row in the main table. Four things are required:

- Efficacy with specific numbers for each reported trial, with the population, line of therapy and comparator.
- Safety with incidence rates.
- Dosing and route, meaning dose, frequency and route of administration, as approved or as used in the latest trial.
- Its stage in the indication and region, and the next stated milestone, each with its source.